A business owner may already know a company even when Claude could not identify a contact person there. That is the reason for keeping such a prospect on the list and labeling its contact honestly as unknown rather than dropping it. The practice is illustrated with invented companies in the worked example of the output template for lead-finder, a skill in Anthropic's Small Business plugin, where row 3 is the prospect with the unknown contact.